**Q: Real-time risk with financial AI agents: what do you actually have to implement?**

Four things, as listed in Anthropic's October 30, 2025 article "Building AI agents for financial services":

1. **Transparent reasoning** that financial professionals can validate and explain to clients.
2. **Clear escalation pathways** for complex or ambiguous financial situations.
3. **Override capabilities** that let advisors reject AI recommendations when client circumstances warrant it.
4. **Fail-safe defaults** that prioritize customer protection over operational efficiency.

The article ties these requirements to the fact that financial agents often make choices with an immediate effect on customer accounts, market positions, or regulatory standing. The fourth item states an explicit priority: the defaults put the customer's protection ahead of efficiency.